An IT technician at a small architecture firm has been asked to note what a PDF plugin for Claude can actually call before the team starts using it. He begins with the basics: how many tools it has, and which ones handle getting a document open and controlling what is displayed.

The plugin is Nutrient PDF Editor, listed in the Claude marketplace. It provides 16 tools, the named operations the plugin makes available. Four of them cover opening and closing documents and the view state, which is the state of the viewer showing the PDF:

- open_document
- close_document
- get_view_state
- set_view_state

The first pair opens and closes a document, and the second pair gets and sets the view state. The remaining twelve tools deal with searching and reading, annotations, and form fields.